**Q: We ship a Zoom Video SDK app on both iPhone and Android. I believe verbose logging uses the same property names on each platform. Is that so?**

Yes. In the examples from the testing guide of the Zoom plugin for Claude, in Anthropic's knowledge-work-plugins repository, both platforms use a `ZoomVideoSDKInitParams` object. Setting `enableLog = true` turns on verbose logging, and `logFilePrefix` sets the prefix for the log file names, here "videosdk_debug". The iOS version is written in Swift:

```swift
let initParams = ZoomVideoSDKInitParams()
initParams.enableLog = true
initParams.logFilePrefix = "videosdk_debug"
```

The Android version, in Kotlin, sets the same two properties inside an `apply` block:

```kotlin
val initParams = ZoomVideoSDKInitParams().apply {
    enableLog = true
    logFilePrefix = "videosdk_debug"
}
```